**Q: After a multiagent session in Claude Managed Agents finishes its work, do the transcripts disappear automatically?**

They don't. A session is a stateful resource, and its transcripts persist until you delete them. If you want them gone, deleting them is your step to take.

Relatedly, multiagent orchestration (the beta Claude Managed Agents feature that lets one agent coordinate others within a session, header `managed-agents-2026-04-01`) is not eligible for ZDR, meaning zero data retention. One exception exists: self-hosted Managed Agents under Legacy ZDR. Outside that case, treat the feature as ineligible for ZDR.